**Three role parameters in the Admin API, compared**

Assigning a role through the Admin API uses one of three argument names, depending on who receives the role and where. The examples are Python, under `client.beta.organization` (SDK releases from August 26, 2026 on).

| Call | Role argument | Example value |
| --- | --- | --- |
| `invites.create` | `role` | `"developer"` |
| `users.update` | `role` | `"developer"` |
| `service_accounts.create` | `organization_role` | `"developer"` |
| `workspaces.members.add` | `workspace_role` | `"workspace_developer"` |
| `service_accounts.workspaces.add` | `workspace_role` | `"workspace_developer"` |

People get their organization role through `role`, first in the invitation and later through an update. Taking someone out of the organization needs only the user ID.

```python
client.beta.organization.invites.create(email="user@example.com", role="developer")
client.beta.organization.users.update("user_...", role="developer")
client.beta.organization.users.remove("user_...")
```

Inside a workspace the argument is `workspace_role`. For a person, the workspace ID comes first and `user_id` follows:

```python
ws = client.beta.organization.workspaces.create(name="Production")
client.beta.organization.workspaces.members.add(
    ws.id, user_id="user_...", workspace_role="workspace_developer"
)
```

For a service account the order flips, with the account ID first and the workspace given as `workspace_id`:

```python
sa = client.beta.organization.service_accounts.create(name="inference-worker", organization_role="developer")
client.beta.organization.service_accounts.workspaces.add(
    sa.id, workspace_id="wrkspc_...", workspace_role="workspace_developer"
)
```

Service account endpoints refuse API keys and need an `org:admin` OAuth token. The last call matters for workload identity federation, in which a rule maps an issuer's tokens to a service account: token exchange requires the account to be in the rule's workspace. Skip it for the Default Workspace, which already includes the account.